Spelling out a setting that is already on may look redundant, but it is the recommended practice for dynamic workflows in Claude Managed Agents (beta), the feature that lets an agent launch phased background runs of many agents. Creating an agent with only the type string would enable them by default. The preferred form states it: `multiagent: {"type": "multiagent_20261001", "workflows": {"type": "enabled"}}`. This holds outside Amazon Bedrock, where `multiagent` is limited to the `coordinator` type, and it needs the `managed-agents-2026-04-01` beta header.